Suppose an agent in Claude Managed Agents reaches for a tool and the call halts, waiting for the client to rule on it. Either `always_ask` applied to that call, or `auto` applied and ended with no determination. Both situations are resolved the same way: the client posts an event that identifies the call and carries an allow or deny result. That event is the tool confirmation, sent in Java through the beta method `client.beta().sessions().events().send(...)`.